Hints in an escape-room companion app currently come from `claude-opus-5-6`. The owner asks the developer to try `claude-haiku-5-5`, and the developer spends an evening hunting for the separate interface that he assumes a different model family needs.

The Messages API he already calls covers it. Its support table consists of one row, with the status "Available" and the models "All models", so the API is not confined to a subset of Claude models. On the Claude API with the Python SDK, he puts the new ID in the `model` field:

```python
import anthropic

message = anthropic.Anthropic().messages.create(
    model="claude-haiku-5-5",
    max_tokens=1024,
    messages=[{"role": "user", "content": "Give a small hint for the clock puzzle."}],
)
print(message)
```

The same single row applies on Amazon Bedrock, Amazon Bedrock (bedrock-runtime), Claude Platform on AWS, both versions of Claude Models on Google Cloud, and Microsoft Foundry.